**Nobody on our admin team touched this member's spend limit increase request, yet the Claude API lists it as approved with `auto_approval`. What happened, and how much did they get?**

Your organization's auto-approval setting approved it. When the `resolution` of a `spend_limit_increase_request` has type `auto_approval`, the member's per-user limit for the request's `period` was raised by a fixed amount for the rest of that period. The resolution has three fields with the details: `amount` is the per-user limit the approval set, `increase_amount` is what it added to the limit that stopped the member, and `currency` is the ISO 4217 code for both. The amounts are non-negative integer strings in minor units, so `"50000"` in USD is $500.00. While the raise lasts, the limit's `auto_raise` field gives its expiry.